Priya, a regulatory associate at a small pharmaceutical company, has a compound and needs to know what kind of product the FDA would consider it. The clinical-trial-protocol skill, a Claude Code skill in Anthropic's anthropics/healthcare GitHub repository, settles this first in Step 2.2 of its research step. That workflow runs only when the intervention type in `waypoints/intervention_metadata.json` is "drug" or "biologics".

The skill tells Claude to query Drugs@FDA and the Orange Book for the drug name and determine:

- novelty: a new chemical entity (NCE) or a previously approved moiety;
- over-the-counter or prescription status (21 CFR 330-358);
- controlled-substance status (21 CFR 1308, Schedule I-V);
- product type: small molecule, biologic or biosimilar.

The pathway decision comes next. The skill's protocols are preliminary and are not an official FDA determination.